The `--add-dir` flag gives Claude Code, Anthropic's agentic coding tool, additional directories. Starting with version 2.1.32, skills defined in `.claude/skills/` inside those additional directories are loaded automatically. That version also changed the skill character budget so that it scales with the context window, at 2% of context. Users with larger context windows can therefore see more skill descriptions without truncation.